A small game studio has just launched a multiplayer title, and its producer realizes nobody has written down what counts as a serious outage or who gets called. She doesn't want to start from a blank page.

During setup of the `claude-tag-oncall` plugin (`anthropics/claude-tag-plugins`), which begins with "@Claude set up oncall" in the team's monitoring channel, a team with nothing written down is offered a starting policy doc. It covers severity levels in the team's own words, how incidents are declared, deploy windows, escalation preference and cadences.

The doc is drafted from a bundled template into the team's own doc store, with every default marked "(proposed)" for the team to edit. Once the team accepts it, it becomes authoritative through the same import used for existing runbooks, after which every investigation reads it first.